A progress bar in a film-equipment rental company's admin tool reads 100% signed off, while several controls below it are still listed as outstanding. The bar counts every entry that has sign-off details attached.

The Compliance API's Security posture results can include an `attestation` object that no longer counts. This excerpt of a control entry shows one:

```json
{
  "id": "oauth_conditional_access",
  "status": "not_attested",
  "rating": "not_attested",
  "attestation": {"state": "review_due"}
}
```

When an attestation is not in effect, the control receives the `status` and `rating` it would have with none at all, yet the object may remain, with a `state` other than `in_force` or `null`. The bar should test `state` rather than mere presence. Lapsing does not expose hidden kinds either: attestations the response normally omits, such as Failed ones, stay `null`.